The health check for a live captioning cleanup tool counts failed requests and nothing else. It stayed green through July 2026, yet the developer could not tell whether the quicker service he requested from `claude-opus-4-6` was being delivered.

An error count could not answer that. Fast mode, requested with `speed: "fast"`, was removed for Claude Opus 4.6 on June 29, 2026. After that date such a request raised no error. It ran at standard speed and was billed at standard rates, with no premium pricing.

The signal to monitor is in the response: the `usage.speed` field reported the speed that was actually used. Logging `usage.speed` beside the speed that was requested exposes the mismatch for each call. To continue using fast mode, the tool needed to migrate to Claude Opus 4.8.